# How to turn on claude.ai history import for Claude Desktop on 3P

Claude Desktop on 3P is the Claude desktop app configured to route model inference through a third-party provider, such as Amazon Bedrock, Google Cloud, Microsoft Foundry, or your own LLM gateway. When an organization leaves Claude Enterprise for it, users copy their own history with an import wizard. Two switches control the import. Both start off, and both must be on.

**Step 1: Allow export in claude.ai.** An Owner or Primary Owner of the Claude Enterprise organization opens Organization settings > Data and privacy and turns on **Allow members to export their own data**. A HIPAA-ready organization can't turn this setting on.

**Step 2: Enable the wizard in Claude Desktop.** The method depends on how you deliver settings to devices:

- **Enterprise Admin Console:** go to Capabilities > Claude.ai data import and turn on **Enable import**.
- **MDM or a bootstrap server:** set `enabled` to `true` under `claudeAiImport`.

Users then find the wizard at Settings > Import & export, where they click "Import…".

**Step 3 (optional): Prompt people to import.** Users who never open Settings can be asked to import when they start a new chat or task. The `bannerBehavior` key under `claudeAiImport` controls this prompt. Its values are `off`, `detect`, and `show`, and `off` is the default.

**Step 4 (optional): Go group by group.** To move people in waves, use permission policies in the Enterprise Admin Console to turn on Claude.ai data import for one group at a time. Check overlapping memberships first. For a user who belongs to several groups, only the highest-ranked policy that sets the option takes effect.